**Using Connect to test a tunnel**

**Connect** is the button that a member of your organization clicks to sign in to a connector in claude.ai, and it begins the end-to-end test of a Claude Enterprise MCP tunnel. The member first locates the tunnel's connector in their own connector settings. After signing in, the member asks Claude to use one of the tools that the connector provides.